**What state does the conversation itself have to be in before Claude will accept a compaction request?**

Three problems in `messages` cause a 400 on an on-demand compaction request (Claude API beta, `compact-2026-09-04` header).

An empty list, or any list with no `user` or `assistant` content, returns `compaction_nothing_to_summarize`. Include at least one such message.

A last `assistant` turn that ends in a tool call with no result yet is also rejected. Send that turn's tool results, then compact.

The third applies to models with preserved thinking. A 400 whose message says a thinking block is `bound to a different conversation` means that a thinking block in the request failed the prefix check. Handle that error in your code first, and compact afterward.